**Q: All our Claude usage is in Microsoft Foundry, hosted on Anthropic. I'd like to keep user profiles inside Foundry too. Possible?**

No. Microsoft Foundry has no `/v1/user_profiles` endpoints, so the profiles have to be created in an organization on the Claude API. Its credentials are only for managing profiles; your requests to Claude keep using your Foundry credentials.

That Claude API organization must also be linked to the organization that holds your Foundry resource, which your Anthropic account team arranges. Hold off on the `anthropic-user-profile-id` header until the link exists. Before that, any request carrying the ID of a profile from your Claude API organization comes back with a `400`. All of this applies to deployments hosted on Anthropic, not those hosted on Azure.